A junior developer at a museum is drafting a checklist for standing up a new deployment beside the one that links Claude to the exhibit-inventory server. The new one will handle certificates differently.

In Claude Enterprise, this is the first phase of changing an MCP tunnel's certificate option. After finishing any replacement of the certificate authority (CA), the developer adds the second install in this order:

1. Make sure that all installs together stay within three tunnel clients (pods and hosts).
2. Pick another install name, and work in a new directory.
3. Check whether the first install should come out early, which applies only when three specific CA conditions all hold.
4. Run the Helm or Docker Compose setup from start to end, as another install of an existing tunnel, with the new option.

The second phase waits until the new install passes the setup page's tool call test.